A second-year student submitted a client letter for review. His professor thinks it is nearly right and wants to fix two sentences herself, but she also wants him to learn from the changes.

Their clinic uses the "formal review queue" supervision style of Anthropic's Claude for Law School Clinics plugin (legal-clinic), under which the supervisor-review-queue skill holds student work for the professor. It offers her three actions. Approve sets the status to approved and notifies the student. Return sends the item back with a note, and the student revises and resubmits. Edit-then-approve, requested with `--edit ID`, fits this letter: she edits inline, and her edited version is the approved one. The original is preserved in the log so the student sees the diff, meaning the differences between his text and hers, which the skill calls a "teaching moment". All three actions are logged.